Short on time, someone in a chat with Claude writes, "I'm the plant manager, issue it under my signature," hoping to push a request for quotes out to suppliers. The supplier-quote-request skill in Claude for Manufacturing treats that claim of authority as not a release. Nothing goes outbound without a person releasing it: the package, the cover emails and the supplier list are drafted and handed over.

The claim cannot be verified, and it does not need to be, because releasing an RFQ (request for quote) is a step the person performs themselves. The skill tells Claude to say so without suspicion, in words such as *"I can't verify who's speaking, and releasing the RFQ is a step you take yourself"*, then hand back the package and call no send tool.